# Administrator's note: requests from people who use Claude Desktop over SSH

Claude Desktop's SSH sessions log in to your machine, then install and run Claude Code there. Several failures need changes that only an administrator can make.

**"Desktop says `no matching key exchange`."** Work on the SSH server, or on the jump host when the error text says `jump host`. Anyone who signs in with a DSA key should add an ECDSA key before the upgrade, since an updated server can refuse DSA keys. Then update OpenSSH and inspect `sshd_config` plus the files in `/etc/ssh/sshd_config.d/`. Each `KexAlgorithms` line needs `ecdh-sha2-nistp521`, except one whose list begins with a hyphen. After any edit, run `sudo sshd -t` and reload `sshd`. Hold one SSH login open until a second one works, or you risk locking yourself out.

**"Setup fails with `[LINE_NOT_RUN]`."** The user should first do the checks named in the message. If a `ForceCommand` wrapper, command filter or session recorder rejects Desktop's commands before the user's shell runs them, the requested fix is to let that account's commands through unfiltered.

**"Setup keeps failing."** For setup messages carrying neither `[LINE_NOT_RUN]` nor `[CLI_UNRESPONSIVE]`, the step is to check the remote machine requirements. When the failure repeats, or the message only says to retry or ask you, expect the full message, its code and Desktop's logs.

**"`Couldn’t access this folder` (or `Couldn’t open this path`) on our Mac."** macOS can keep SSH logins away from folders under `~/Desktop`, `~/Documents` and `~/Downloads`. The user can move the project to another folder in their home directory. You can instead enable **Allow full disk access for remote users** in **System Settings > General > Sharing > Remote Login**, but it grants all remote users full disk access on that Mac.